Cloud-platform signing in the Anthropic PHP SDK is performed inside the innermost `$next`, the last closure in the middleware chain. Access-token refresh and authorization for cloud platforms happen there too. A middleware's edits come earlier, so the signature is applied to the changed request, and each call to `$next` signs it again. The header added here is in place before signing:

```php
public function handle(RequestInterface $request, \Closure $next): ResponseInterface
{
    return $next($request->withHeader('x-trace-id', bin2hex(random_bytes(8))));
}
```